Picture a developer about to paste a `curl` request that borrows the `ant` CLI's access token to call the Claude API, and who cannot recall which organization and workspace were used at the last `ant auth login`. The CLI can confirm both for the current login, and it adds a warning if an environment variable has overridden that login. The command that does this is:

```bash
ant auth status
```